**Worked example: summarizing reviews overnight with Claude Opus 5.6**

A shop wants a summary of each customer review by morning. Nobody waits on the replies, so the job suits the Message Batches API (`POST /v1/messages/batches`), which handles Messages API requests asynchronously and halves the price of all token usage. If the shop later adds vision, tools or prompt caching, the job can remain a batch, because those features are supported along with most others in the Messages API.

The Python script below submits, waits and collects.

```python
import time
import anthropic
from anthropic.types.message_create_params import MessageCreateParamsNonStreaming
from anthropic.types.messages.batch_create_params import Request

client = anthropic.Anthropic()
reviews = ["Fast shipping, but the lid was cracked.", "Works well and easy to clean."]

message_batch = client.messages.batches.create(
    requests=[
        Request(
            custom_id=f"review-{i}",
            params=MessageCreateParamsNonStreaming(
                model="claude-opus-5-6",
                max_tokens=16000,
                messages=[{"role": "user", "content": f"Summarize: {review}"}],
            ),
        )
        for i, review in enumerate(reviews)
    ]
)

while True:
    batch = client.messages.batches.retrieve(message_batch.id)
    if batch.processing_status == "ended":
        break
    time.sleep(60)

summaries, other = {}, {}
for result in client.messages.batches.results(message_batch.id):
    if result.result.type == "succeeded":
        msg = result.result.message
        summaries[result.custom_id] = next(
            (b.text for b in msg.content if b.type == "text"), ""
        )
    else:
        other[result.custom_id] = result.result.type
```

In the first stage, every review becomes a `Request` with a `custom_id` and its call parameters, and `create` returns an object whose `id` drives the later steps. The second stage retrieves the batch once a minute and stops when `processing_status` equals `"ended"`.

The third stage iterates over the results. A successful one holds its message at `result.result.message`, and the `next(...)` expression picks the first text block or falls back to an empty string. The three remaining types, `"errored"`, `"canceled"` and `"expired"`, go into `other` under their `custom_id`, so the shop can see which reviews still lack a summary.